**`index` doesn't carry over between responses**

`index` identifies a content block in stream events, and in Resumable Messages (Claude API, beta) it begins at 0 in every response of a turn. A block interrupted at `index` 1 in the paused stream can return at `index` 0 in the resuming one. A client therefore builds each response's blocks separately, using every delta, including those with `"replayed": true`, which repeat output that the paused response already returned.